**When two repos are mounted in the same Claude Managed Agents session and one GitHub token covers both, where do I write the token? Once at the top of the call?**

Write it inside each entry. A session gets several repositories through one `{type: "github_repository", ...}` hash per repository in the `resources` array, and every hash states its own `authorization_token`. The value can be the same in both, as in this Ruby array, which mounts the frontend at `/workspace/frontend` and the backend at `/workspace/backend`. Pass the array as `resources:` to `client.beta.sessions.create`.

```ruby
resources = [
  {
    type: "github_repository",
    url: "https://github.com/org/frontend",
    mount_path: "/workspace/frontend",
    authorization_token: "ghp_your_github_token"
  },
  {
    type: "github_repository",
    url: "https://github.com/org/backend",
    mount_path: "/workspace/backend",
    authorization_token: "ghp_your_github_token"
  }
]
```